**Claude's reply contained three `tool_use` blocks. I was going to send a request after each tool finishes, so Claude gets results sooner. Good idea?**

No. On the Claude API, a single response may request several tools, and you should handle every one of those calls before continuing. Gather the three outputs and return them together in one `user` message, not in three separate messages.

If one call is slow, async tools cover that case without breaking the rule. The single `user` message still accounts for all three calls, but the slow one is represented by a running result in place of its final output. The actual outcome of that call then follows in a later message.